**Q: I gather the Dext connector can report time both per client and per staff member in Claude. Have I got that right?**

That's right, and it can report at team level too. The capacity features of the Dext connector for Claude show time spent by client, by colleague or across the team. One of the example questions on its Claude marketplace listing is a capacity question: "where did the team's time actually go last month?" The connector brings practice data from Dext, a bookkeeping automation platform, into Claude, and the listing says its answers are grounded in live Dext data.